Counsel sometimes face decisions beyond their own authority: a hold decision may need the general counsel (GC), a settlement offer may exceed their band, or a demand may be one they can't answer alone. The litigation-legal plugin records who such a matter goes to, and three kinds of answer are accepted: a person's name, a role, or "I decide myself." The `/cold-start-interview` skill in anthropics/claude-for-legal collects this in Pillar 1 through its plain-English escalation question.